A tabletop role-playing app uses an agent as game master, and the agent jots campaign facts into a memory store, the collection of text documents that Claude Managed Agents lets an agent read and write across sessions. Sixty game nights later, notes about one villain are scattered over many documents, and some plot turns survive only in the conversations themselves. The developer has considered rewriting everything by hand over a weekend.

Dreams is the Claude Managed Agents feature for this. It is a job with two inputs, a memory store and past session transcripts, and one output: a new, reorganized memory store. Run on the campaign, the job reads the game master's existing notes along with the transcripts of earlier game nights, then writes the restructured result as a new store.